# Design note: ordering the first and second messages of a Managed Agents session

**Context.** A Python SDK script for a self-hosted Claude Managed Agents server starts a session with a task, then asks a follow-up question and prints the answer. Below, `client` is an `Anthropic()` client pointed at the server.

**First message.** It travels in the create request through `initial_events`, so no separate send is needed.

```python
session = client.beta.sessions.create(
    agent=os.environ["AGENT_ID"],
    environment_id=os.environ["ENVIRONMENT_ID"],
    initial_events=[
        {
            "type": "user.message",
            "content": [{"type": "text", "text": "List the files in the working directory."}],
        },
    ],
)
```

The response carries an ID with the `sesn_` prefix. The agent starts at once, which means a turn is already under way.

**The gap between messages.** The follow-up is held back until the session is idle. Its reading loop exits when a turn ends, and if the first turn is still running, that turn's ending can stop the loop before the second reply appears. During development, the status can be checked in the server's console or with `ant beta:sessions connect`.

**Second message.** The stream is opened before the send, because a stream only delivers events that follow its opening.

```python
with client.beta.sessions.events.stream(session.id) as stream:
    client.beta.sessions.events.send(
        session.id,
        events=[
            {
                "type": "user.message",
                "content": [{"type": "text", "text": "Summarize what you did in one sentence."}],
            },
        ],
    )
    for event in stream:
        match event.type:
            case "agent.message":
                for block in event.content:
                    if block.type == "text":
                        print(block.text, end="")
            case "session.status_idle":
                if event.stop_reason.type != "requires_action":
                    break
            case "session.status_terminated":
                break
```

The reply arrives in `agent.message` events, and the loop prints their text blocks.